Some extracted data has two levels: values that occur once per document, such as an invoice number, date, total and customer, and records that repeat, such as billed lines. With structured outputs on the Claude API, where the response follows a schema sent in the request, the Anthropic Python SDK lets a developer model the repeating record as its own class and refer to it from the outer one. The technique is nested Pydantic `BaseModel` classes, joined here by `list[LineItem]`:

```python
from pydantic import BaseModel


class LineItem(BaseModel):
    description: str
    quantity: float
    unit_price: float


class Invoice(BaseModel):
    invoice_number: str
    date: str
    total_amount: float
    customer_name: str
    line_items: list[LineItem]
```